`CLAUDE_CODE_EXTRA_BODY` is an environment variable that overrides the request body in Claude Code. Since v2.1.206, a value exported in the dispatching shell, meaning the shell from which a session is dispatched, has reached background sessions. Earlier versions ignored the override for those sessions. Background sessions keep running without a terminal attached and are listed in agent view, which is in research preview.